The maker of a physics-homework tutor wants to try something newer than the standard API offers: having long problem-solving chats condensed while Claude's recent reasoning stays usable. She wonders how a request asks for a capability at that stage.

On Claude Platform, beta headers do this job. They give access to experimental features and new model capabilities before those become part of the standard API. For compaction and preserved thinking, in beta on select models, the header is `compact-2026-09-04`. With the Python SDK on the Claude API, headers go in the `betas` list:

```python
summary = client.beta.messages.create(
    model="claude-sonnet-5-6",
    max_tokens=16000,
    betas=["compact-2026-09-04"],
    messages=older_messages,
    compaction={"type": "summarize"},
)
```

Here `client` is `anthropic.Anthropic()` and `older_messages` holds the turns to summarize. The list can hold several headers; `prefix_mismatch_behavior`, for example, also needs `thinking-binding-controls-2026-08-01`.